When requests through a Claude Enterprise MCP tunnel begin to fail, an expired credential is one possible cause. Three can lapse: the certificate authority (CA), the server certificate, and the connect token, all belonging to the installed tunnel stack. A single expiry is enough to break traffic even if the other two remain valid, which is why every one of them needs its own reminder ahead of the date.